Sandboxed commands in Anthropic Sandbox Runtime (srt) on Windows can read the installing user's profile, credential stores excepted, because `windows-install` grants that access once its elevated part has finished. The grant runs unelevated as that user, and a large profile needs minutes on the first pass. Beforehand the installer prints one line announcing it and naming the configuration files that can hold feed tokens. Going without the grant leaves a working sandbox that reads nothing in the profile. Pass `--skip-profile-grant` to avoid it, or reverse it later with `srt-win profile forget`.